**Intune compliance for Macs using brokered sign-in**

Intune compliance status matters for Claude Desktop on 3P on macOS when a Conditional Access policy requires a compliant device. In that case a Mac signing in to Microsoft Entra ID through the OS identity broker must also be marked compliant in Intune, as the policy requires. Organizations whose MDM (mobile device management) system is not Intune use the partner device-compliance integration, which reports compliance to Intune and Entra.